**Worked example: how Pluto scoped its Claude Enterprise connectors**

Pluto is the example company in Claude Academy's course on deploying Claude Enterprise. Its choices show how an organization can grant connectors, the links that let Claude reach other applications, at different depths for different groups.

| Connector | Who gets it | Depth |
|---|---|---|
| Drive | Every group | Read-only |
| Wiki | Every group | Read-only |
| Ticket tracker | Engineering | Read-write, with the risk owner's sign-off |

**Broad read access.** The drive and the wiki went to every group. Enabling a first connector for a group is one of the higher-leverage moves in a rollout, because a team that connects a tool early has live context to work with from day one, and that can drive early adoption.

**One write grant.** Engineering's workflow files tickets all day, so Pluto added the ticket tracker read-write for that group. Write access means that Claude, acting as the member, can change or overwrite information in the tracker. For that reason it calls for a different level of sign-off than read access, and at Pluto the risk owner approved the grant.

**A tighter group.** Payments-eng, which Pluto keeps separate from Engineering, stayed read-only. A connector whose data sits outside that group's remit was left off it entirely.

Each of these choices uses one of the three controls that an Owner or Primary Owner holds. Adding the drive, wiki and tracker is the choice of connectors. Leaving a connector off payments-eng is per-group scoping. Read-only or read-write is the access depth, available where a connector offers it.